The Get RBAC Group Claude Code Managed Settings endpoint of the Claude API, which reads one RBAC Group's Claude Code managed settings, accepts an organization-level Admin API key as its credential. The key needs the `read:claude_code_managed_settings` scope. The endpoint is `GET /v1/organizations/claude_code/managed_settings/rbac_groups/{rbac_group_id}`, in the Claude Code Managed Settings API, a beta limited to Claude Enterprise organizations.